Halfway through debugging a thesis simulation, a physics graduate student wipes her Claude Code conversation to start fresh. A minute later she realizes the earlier discussion held the reasoning she needed, and she asks whether it can be recovered.

It can on Claude Code 2.1.191 or later. That release added `/rewind` support for resuming a conversation from before `/clear` was run. `/clear` is the command she used to wipe the conversation, and `/rewind` now reaches back past that point.

She types:

```
/rewind
```

From there she can resume the conversation as it stood before the `/clear`, so she does not need to explain the simulation and its bug to Claude again from the beginning.